# The `ant auth login` sign-in and Claude Code billing

The sign-in created by `ant auth login` bills usage to your Claude Console organization, and Claude Code can continue on it after your claude.ai login ends. Version 2.1.319 (November 6, 2026) added a warning for that switch. It also added a line at startup that names the Claude Console organization being billed, shown in a case where Claude Code uses this sign-in.